The night before a board meeting, a nonprofit's finance manager has a deck with several problems: the slides are out of order, the headings are inconsistent, the budget numbers live in a spreadsheet, and two useful slides sit in last year's presentation.

With the Google Slides plugin connected, Claude can handle each of these jobs. It can summarize the deck so he can check the overall story, add slides and reorder them, and write or restyle text so the headings match. It can insert tables, images, and charts from Google Sheets, which covers the budget figures. It can also bring in slides from another presentation, so last year's two slides can move into the current deck. He links the presentations and asks Claude for each change.